**I'm brand new to all this and trying to sort out the different ways people actually use AI. Sometimes it seems like giving orders, sometimes like brainstorming together. Does Claude Academy have names for these?**

It names three. Claude Academy's "AI Fluency: Framework & Foundations" course calls them Automation, Augmentation and Agency. With Automation, the AI completes specific tasks based on your instructions, which matches your "giving orders" case. Augmentation is the brainstorming case: you and the AI collaborate as partners in creative thinking and task execution. Agency is the one you didn't mention, where you configure the AI to work independently on your behalf. All three are introduced in the lesson "Why do we need AI Fluency?".